**Q: My plugin's name is definitely unique, yet Create Plugin still gives me a 409. I thought 409 always meant a duplicate plugin name?**

There is a second kind of 409, so check `error_code`. In the Claude Plugins API (Claude Enterprise organizations only), Create Plugin at `POST /v1/organizations/plugins` returns `skill_name_taken` when a Plugin is going into the organization's library marketplace and one of its skills has the name of an organization skill that the Plugins API does not list. The library marketplace is where a Plugin lands when you omit `marketplace_id`.

The conflicting name is in `details.skill_name`. Two fixes exist: rename the skill inside your Plugin, or remove the organization skill in claude.ai. A duplicate Plugin name, by contrast, returns `plugin_name_taken`.